Toolset entries for computer use and browser use are where `cache_control` belongs when you cache these Claude API tools. With `"cache_control": {"type": "ephemeral"}` on the entry, the prompt caching breakpoint falls right after the toolset's definition. The API doesn't accept the marker inside a member tool's `configs` entry. The reason is that a toolset's members are loaded as one definition rather than as separate tools.